**Where a custom Claude for Android widget saves its data**

A custom Claude for Android widget saves counts, lists, and other entries on the device where they were entered. They don't sync to another device and aren't in backups, though the widget can send them to an allowed site, a connected app, or Claude. Among other cases, the entries are lost when the user signs out of Claude, when the session ends (for example, it expires or Log out of all devices is used), or when Claude is uninstalled or its storage cleared. Custom widgets are in beta on the Pro, Max, and Ultra plans.